**Which simple types can a schema field have, and what do I use for true/false?**

Ruby has no built-in Boolean class, so I'm unsure what to write for a yes/no field in an `Anthropic::BaseModel`. While I'm asking, what are the other basic types in the Anthropic Ruby SDK?

**Answer:** Use `Anthropic::Boolean` for true/false values. It is one of four basic types. `String` holds text and can carry optional validation such as `min_length: 3`, `Integer` holds whole numbers, and `Float` holds decimal numbers.

```ruby
required :code, String, min_length: 3, doc: "Airport code (e.g., JFK)"
required :age, Integer, doc: "Age in years"
required :price, Float, doc: "Price in USD"
optional :flexible_dates, Anthropic::Boolean
```

These lines go inside a class that inherits from `Anthropic::BaseModel`. Only the boolean type carries the `Anthropic::` prefix, and the other three are the plain Ruby classes.